When teams across a company keep creating Claude Platform workspaces, it helps to choose the controls once, at the organization level, so that each new workspace uses them. Enterprise Frontier Safeguards (EFS, currently in beta) offers this through **Policy for new workspaces**. Setting it is optional. An organization can get access, add its cloud resources, turn on EFS for a workspace and check the setup without ever defining a policy.